**Q: So I can tell from Terraform whether an agent has bash turned on? And the same goes for edit and glob?**

Yes to both. The `anthropic_beta_agent` data source in the Anthropic Terraform provider (public beta) reads a Claude Managed Agents agent, and its `bash`, `edit` and `glob` entries under `tools.agent_toolset_20260401.configs` share one shape. Each has two read-only attributes. The `enabled` attribute is a Boolean. The `permission_policy` attribute is a nested Attributes object described as "Permission policy for tool execution." For bash, the paths are `tools.agent_toolset_20260401.configs.bash.enabled` and `tools.agent_toolset_20260401.configs.bash.permission_policy`; replace `bash` with `edit` or `glob` for the other two tools.